**Design note: which Anthropic Python SDK settings go in code and which in the environment**

A team runs one Python service against the Claude API on laptops and on a shared test server. This note sorts three settings by where each one is set.

*Endpoint.* The base URL is the address that the client sends requests to. The SDK takes it from the `base_url` argument of `Anthropic(...)` or from the `ANTHROPIC_BASE_URL` environment variable. The team uses the variable where the address changes per machine, and the argument in test scripts that always target one server.

*Logging.* SDK log output is switched on from outside the program. With `ANTHROPIC_LOG=debug` or `ANTHROPIC_LOG=info` set, the SDK logs through the `logging` module of Python's standard library.

*HTTP client.* A proxy is configured on the object passed as `http_client`. The synchronous client takes `DefaultHttpxClient`, and its async counterpart is `DefaultAsyncHttpxClient`. These classes keep the SDK's default timeouts and connection limits, which is the reason to choose them over a raw `httpx2.Client`. A client from the `httpx` package is never acceptable. Since version 1.0 the `anthropic` package is built on `httpx2`, and `httpx` objects are rejected or fail at request time.

The test scripts therefore build their client like this:

```python
from anthropic import Anthropic, DefaultHttpxClient

client = Anthropic(
    base_url="http://my.test.server.example.com:8083",
    http_client=DefaultHttpxClient(proxy="http://my.test.proxy.example.com"),
)
```

The proxy address is an argument of `DefaultHttpxClient`, while the server address is an argument of `Anthropic`. On machines where `ANTHROPIC_BASE_URL` is set, the `base_url` line is left out and the `http_client` line stays.